**Browsing, judging and installing are separate jobs**

Installation of a community legal skill is left to the skill-installer skill, and judging its quality is left to the user, who reads the `SKILL.md` definition file because the browsing tool supplies no ratings or reviews. Skills hosted elsewhere on the internet will not appear in results, since only watched registries (the collections on the user's watchlist) are searched. These boundaries are set out for `registry-browser`, the browsing skill of the Legal Builder Hub plugin in Anthropic's anthropics/claude-for-legal repository.